`entra_scope`, the Claude Office add-in key that requests an access token, needs preparation on the Entra app registration. The admin uses **Expose an API** (Application ID URI `api://<guid>`), adds a scope such as `access_as_user`, grants the same app delegated permission to it, and grants admin consent for the tenant. In the app manifest, `accessTokenAcceptedVersion: 2` makes the token use v2.0 claims (`iss = login.microsoftonline.com/<tid>/v2.0`, `azp`, `preferred_username`). Left unset, it yields v1.0 tokens, which the validator may reject.